**`user-profiles-2026-08-18` and `user-profiles-2026-09-04`**

`user-profiles-2026-08-18` and `user-profiles-2026-09-04` are beta values for older formats of the user profiles resource. As of version 2.19.0 of the Anthropic Go SDK (2026-12-07), passing either one returned that older format. The warning attached to this behavior was that the SDK's types did not describe those formats. In that release the beta resource no longer sent any beta value by default.